**The Ory Agent Plugin for Claude Code: an overview**

The Ory Agent Plugin is Ory's plugin for Claude Code, listed in the Claude plugin marketplace. Its listing describes it as providing "scaffolding skills, a local Ory instance, and authentication, authorization, and audit for every tool call". The plugin bundles four kinds of components: an MCP server, skills, slash commands and hooks.

*MCP server.* The server is called Ory Claude MCP, and it runs on the user's own computer.

*Skills.* Each skill is a named capability with a description of the task it handles. Six are listed:

- ory-auth-setup
- ory-build-agent
- ory-build-integration
- ory-contribute-integration
- ory-e2b-sandbox
- ory-local-dev

*Slash commands.* Three commands, each written with a leading slash, come with the plugin: `/local-up`, `/local-down` and `/temporal-up`.

*Hooks.* A hook runs when a particular event occurs, and the plugin includes six. Two of them mark the edges of a session: SessionStart runs when a session starts, and SessionEnd runs when it ends. Three surround tool calls: PreToolUse runs before a call, PostToolUse runs after one, and PostToolUseFailure runs after a call fails. The sixth, PermissionRequest, runs when Claude asks for permission.

In total, the Ory Agent Plugin listing names one MCP server, six skills, three slash commands and six hooks.